An environment's Secret is safe to delete in self-hosted Claude Managed Agents when the log of the Job that checks environment keys says `Secret {namespace}/{name} records key {key}`. Use the namespace and name from that line:

```bash
kubectl -n <namespace> delete secret <name>
```

Run the server's `helm upgrade` afterward, and it recreates the Secret with a new environment key. This replaces a key that the restored database doesn't have. For any other error in the log, leave the Secret alone and fix that error.